# Incident review (hypothetical): Claude went quiet in a support channel

**Context.** A Claude Enterprise organization managed a Slack channel with `anthropic_beta_claude_tag_slack_channel`, a resource of the Anthropic Terraform provider built on the beta Claude Tag API. The resource's `settings` declared only `model`, and the `enabled` value that the channel inherited was `false`.

**What happened.** An admin turned Claude on for the channel in claude.ai and added instructions. Days later, an apply for an unrelated change turned Claude off and removed the instructions.

**Cause.** The channel and workspace resources require `settings`, and Terraform clears any of these five that the configuration omits: `enabled`, `instructions`, `model`, `environment_id` and `guest_policy`. An empty `settings = {}` clears the full set. A direct API request behaves differently and leaves an omitted setting alone.

Edits to those five settings in claude.ai or Slack last only until the next apply, which restores declared settings and clears omitted ones. With its stored `true` cleared, the channel inherited `false`. The stored instructions couldn't be recovered.

**The reverse risk.** Had the channel stored `false`, clearing it would have turned Claude on unless the inherited value was also `false`, since Claude is on when no settings level sets `enabled`. Only an explicit `enabled = false` keeps it off regardless.

**Actions.**

- Declare `enabled` and `instructions` in the channel's `settings`.
- Read the effective state with the single-channel data source and `include_inherited = true`, which returns settings after inheritance instead of stored ones. That data source and the single-workspace one also accept `find_one_by`, which finds the `slch_` or `slws_` ID from Slack's IDs.
- Ask an organization owner to turn on Claude Tag read-only mode. It stops most outside changes and doesn't block the provider.